**Is a leftover user profile after a timeout a problem?**

It causes no harm. An extra record for the same end customer can appear on the Claude API when a request to create a user profile times out and the SDK sends it again, so that two user profiles get created. Treat the `uprof_` ID in the response you actually received as the customer's only ID: put it on your customer record and use it for attribution. You can delete the other one. The call that behaves this way is `POST /v1/user_profiles`.